**I finished my bank rec, but nobody has signed off on it yet. In the close-management skill from Anthropic's finance plugin, I can mark it Complete, right?**

Not yet. In that skill, Complete means the task is finished and has also been reviewed or approved, so a reconciliation still awaiting sign-off does not qualify. The close-management skill defines five statuses for month-end close tasks. Not Started means the task has not begun, possibly because it is waiting on dependencies. In Progress means someone is actively working on it. Blocked means it cannot proceed because of a dependency, missing data or an issue. At Risk means it is in progress but may not meet its deadline. Complete is the fifth, with its review requirement.